`bedrock-mantle:CreateInference` is the action that the permissions policy of an IAM assumed role grants for Claude in Amazon Bedrock, and it is granted only on the allowed model ARNs. The administrator who creates the role scopes it to the Claude models in use. A second policy, the trust policy, names the identity provider, which can be SAML, OIDC or AWS Identity Center.